**Worked example: a Monday and Wednesday Zoom meeting with co-hosts**

A team wants a recurring Zoom meeting on Mondays and Wednesdays, with colleagues added as co-hosts. The steps follow the Meeting Automation guide of the Zoom plugin, a partner-built Claude plugin in Anthropic's knowledge-work-plugins repository.

According to that guide, the code needs a Server-to-Server OAuth app or an OAuth app with the `meeting:write` scope. The variable `accessToken` below holds the bearer token.

The series is created with `type: 8`, the value for a recurring meeting at a fixed time. Inside `recurrence`, `type: 2` makes it weekly (`type: 1` would make it daily), and `repeat_interval` controls how often it repeats. Days are numbered from Sunday as 1, so Monday is 2 and Wednesday is 4, and `weekly_days` takes them as the comma-separated string `'2,4'`.

```javascript
const axios = require('axios');

const response = await axios.post(
  'https://api.zoom.us/v2/users/me/meetings',
  {
    topic: 'Weekly Team Sync',
    type: 8,
    start_time: '2024-01-15T14:00:00Z',
    duration: 60,
    recurrence: {
      type: 2,
      repeat_interval: 1,
      weekly_days: '2,4',
      end_date_time: '2024-12-31T00:00:00Z'
    }
  },
  { headers: { 'Authorization': `Bearer ${accessToken}` }}
);
```

Co-hosts come next, and the guide notes that they must be set before the meeting starts. Its function patches the meeting, joins the email addresses with semicolons into `alternative_hosts`, and sets `alternative_hosts_email_notification` to `true`.

```javascript
async function addCoHosts(meetingId, emails) {
  await axios.patch(
    `https://api.zoom.us/v2/meetings/${meetingId}`,
    {
      settings: {
        alternative_hosts: emails.join(';'),
        alternative_hosts_email_notification: true
      }
    },
    { headers: { 'Authorization': `Bearer ${accessToken}` }}
  );
}
```

The two lists use different separators: commas for days and semicolons for co-host emails.